**Q: I've got a shell loop with `ant` that opens a session's event stream, sends a message and prints replies. Works nicely. Can I build my product on it?**

Keep it for interactive exploration and demos. That pattern, called stream-before-send because `ant beta:sessions:events stream` is opened ahead of `ant beta:sessions:events send`, is a quick way to watch a Claude Managed Agents session through the Anthropic CLI's beta commands.

Move to the SDK when application code has to react to `agent.tool_use` or `agent.custom_tool_use` events, reconnect after a dropped stream, or remove duplicates by checking against `events.list`. This follows the general split between the two tools: the CLI manages relatively static resources such as agents and environments, while your application drives sessions through SDK calls such as `sessions.create()`, `events.stream()` and `events.send()`.